How much of a Claude API prompt cache is lost depends on how early the change lands. Adding a property to a tool's `input_schema` modifies a tool definition, which invalidates the tools, system and messages caches together. Switching web search or citations on or off invalidates the system and messages caches. Both outcomes follow from the prefix hierarchy, `tools` → `system` → `messages`, in which a change at one level invalidates that level and everything after it.